`monthOverMonthChange` is a field in the `previousMonth` part of the object returned by `getUsageDashboard()`, the usage dashboard example in the partner-built Zoom plugin for Claude (anthropics/knowledge-work-plugins). It subtracts the previous month's Zoom Video SDK participant-minutes from the current month's, divides by the previous month's participant-minutes and multiplies by 100. The result is formatted to one decimal place with a percent sign. In the code, `usage` is the current month and `previousUsage` the month before.

```javascript
monthOverMonthChange: (
  (usage.totalParticipantMinutes - previousUsage.totalParticipantMinutes) /
  previousUsage.totalParticipantMinutes * 100
).toFixed(1) + '%'
```